The context window of a Claude model counts everything in a Claude API request. That covers the system prompt, the tool definitions, and every message in `messages`, including tool results, images, and documents. Output is counted as well: whatever Claude generates for the turn takes up space in the window, and its extended thinking is part of that output. No part of the request or the turn's output is exempt from the count.